Ephemeral and living are the two buckets into which the Claude Code team finds that artifacts (anything Claude makes for a user) typically fall. Ephemeral artifacts are useful for a short period, are not maintained, and are disregarded as time passes. Living artifacts provide lasting value over long periods, are frequently maintained or connected to live data, and are referenced or viewed often. According to Kevin Martin's December 16, 2026 article, an artifact sometimes starts as one kind and drifts into the other.